Porting a TypeScript agent that uses `compactionControl` to Go, Java, C# or PHP leaves one setting without a match. Each of those SDKs for the Claude API has a tool runner, yet none summarizes history on the client through `compaction_control`. The ported request should instead ask Anthropic's servers to compact at a token threshold, through its `context_management` parameter. The edit to pass there is `compact_20260112`, which selects server-side compaction and works alongside the tool runner.